The tool use system prompt, which the Claude API adds automatically when a request provides at least one tool in `tools`, has a size that depends on the model. With `tool_choice` set to `auto` or `none`, it is 285 tokens on Claude Opus 5.6 and on Claude Sonnet 5.6. Under the same settings it is 286 tokens on Claude Opus 5.5 and on Claude Sonnet 5.5. These tokens count toward the cost of the request.